**What replaces `/v1/organizations/tunnels`**

Code that works with tunnels through the Admin API at `/v1/organizations/tunnels` is calling endpoints that have been superseded. They stay reachable for the length of a migration window. Their replacement on the Claude API uses paths under `/v1/tunnels` and is called the Tunnels API. Anyone moving over should note that the replacement is a research preview: requests need `anthropic-beta: mcp-tunnels-2026-06-22`, and changes can arrive with no deprecation period.